**`message.GetRole()` can return `nil` in the Claude API Go SDK v2**

`message.GetRole()` reports the role of a `MessageParam` in Go SDK v2 (API version `2026-10-21`) as a pointer to a `string`. When none of the union's fields is set, the pointer is `nil`. There are no typed constants to compare against, because `MessageParamRole` and `BetaMessageParamRole` were removed together with their constants. The alternative is to test the union field directly, which also gives access to the content:

```go
if message.OfUser != nil {
	blocks = message.OfUser.Content
}
```